**Stopping the assistant across the company**

A nonprofit's two-month trial of an AI teammate in Slack has ended, and the board won't decide on next steps until spring. Elias, the administrator, started listing every channel so that he could remove the assistant from each one.

A single switch covers it. The assistant is Claude Tag, Claude working in a team's Slack channels on Team and Enterprise plans. Elias goes to `claude.ai/admin-settings/claude-tag` and turns off **Enable Claude Tag in Slack**, which sits among the organization-wide settings at the top of the page.

The switch reaches beyond channels: turning Claude Tag off also turns off direct messages, so Elias warns the staff who message Claude one to one. He leaves **Connected workspaces** on the **Slack** page alone, because disconnecting a workspace is a separate action that permanently deletes its Claude data.